Before drawing any network diagram, the developer of a car-wash chain's scheduling assistant ran a quick test: she turned off her laptop's VPN, joined her phone's hotspot and called the bay-availability server. It answered. That server speaks the Model Context Protocol (MCP), and she had assumed Claude would need a special route into the company network to use it.

Her test is the check to make before setting up an MCP tunnel. A tunnel gives Claude a path to a private MCP server, one that can't have a public endpoint or can't accept inbound traffic from Anthropic's IP addresses. A server that the internet can already reach should be connected directly, with no tunnel. She can use the Messages API MCP connector, the Claude Managed Agents MCP connector, or a custom connector in claude.ai, depending on where Claude will use the server.